**Q: New to building agents on the Claude API. Once my agent has read a file and written notes about it, the file text is gone from the conversation, right?**

No. Taking notes doesn't remove anything. With no context management configured, each file-read result stays in the message history and goes along with every later request.

The Claude Cookbook's context engineering notebook (March 20, 2026) showed this with its baseline research agent. The agent read four documents, saved notes with a `record_finding` tool, read four more, and saved notes again. By the end of the run the model was carrying hundreds of thousands of tokens of file contents on every turn, about 322,946 of 335,279 total, and most of it was documents already processed and noted. To drop those old results, you need a strategy such as tool-result clearing or compaction.